**Q: I want Claude Code in Docker to review my repo but never change it. It still needs scratch space, though. Also, can I mount `~/.aws` for convenience?**

Skip that mount: sensitive host directories like `~/.aws`, `~/.ssh`, and `~/.config` should stay out of the container. For the rest, use these flags, which suit Agent SDK applications as well:

```bash
docker run \
  --read-only \
  --tmpfs /tmp:rw,noexec,nosuid,size=100m \
  -v /path/to/code:/workspace:ro \
  agent-image
```

The `:ro` mount lets the agent analyze your code without modifying it. `--read-only` makes the container's root filesystem immutable, so the agent can't persist changes there. The `--tmpfs` flag supplies a writable `/tmp`, whose contents disappear when the container stops.